**`CLAUDE_CODE_MAX_MCP_DESCRIPTION_LENGTH` (Claude Code environment variable)**

`CLAUDE_CODE_MAX_MCP_DESCRIPTION_LENGTH` sets the maximum length, in characters, of the MCP tool descriptions and MCP server instructions that Claude Code sends to the model. Two default limits exist: 4096, and 16384 for the description of a tool that Claude loads through tool search. Your value replaces both of them. It must be a positive whole number in plain digits; anything else is ignored and the defaults apply. Claude Code v2.1.280 or later is required.

```bash
export CLAUDE_CODE_MAX_MCP_DESCRIPTION_LENGTH="8192"
claude
```